Running a shell command in Anthropic's beta Managed Agents API means passing the command text as a string in a field called `command`. Although that field is formally optional, like its companions `restart` and `timeout_ms`, an ordinary call includes it, and the only case for leaving it out is when `restart` is true. These three fields make up the input of the `bash` tool in the `agent_toolset_20260401` toolset.

```json
{
  "command": "pwd",
  "timeout_ms": 5000
}
```